**What is the Faraday connector I see listed in the Claude marketplace, and do I need anything before I add it?**

Faraday describes itself as a customer context platform, and its connector lets Claude configure and operate your Faraday account through natural-language requests. The coverage runs from configuration through deployment: bringing in customer data, defining populations, modeling behavior, and delivering per-person fields and predictions to the destinations you use. The one prerequisite is a Faraday account, since the connector works on an account that you already have. Information about the platform itself is at https://faraday.ai.